A Claude Enterprise CMEK key, short for customer-managed encryption key, protects data written from the time it's added onward. The key applies to the whole organization, and adding it turns off or changes some features for every user. Once claude.ai shows **Encryption key configured.**, tell your users which features changed. The addition of the key can't be undone.